**`error.data.elicitations` in `URLElicitationRequiredError` (MCP SEP-1036)**

The `elicitations` array inside `error.data` lists the elicitations attached to a `URLElicitationRequiredError` (code `-32042`). Every entry MUST be a URL mode elicitation and MUST include an `elicitationId`, according to Model Context Protocol proposal SEP-1036 (created 2025-07-22, Final, kept as a historical record of the accepted design).

```json
{
  "jsonrpc": "2.0",
  "id": 2,
  "error": {
    "code": -32042,
    "message": "This request requires more information.",
    "data": {
      "elicitations": [
        {
          "mode": "url",
          "elicitationId": "550e8400-e29b-41d4-a716-446655440000",
          "url": "https://oauth.example.com/authorize?client_id=abc123&response_type=code&...",
          "message": "Authorization is required to access your Example Co files."
        }
      ]
    }
  }
}
```